A science museum's membership site wants to prefill its sign-up form with the visitor's address and full name. After login with a Claude account, the decoded token holds an identifier and timestamps, with nothing to put in either box. The request asked only for `openid`.

With signing in with Claude, a Beta Service on Claude Platform, the scopes in the authorization request decide which personal claims the ID token carries:

- The `email` scope is needed for `email`, the address on the person's Claude account, and for `email_verified`.
- The `profile` scope is needed for `name`, the full name on the account.

Both scopes need `openid`, so the museum should set `scope` to `openid email profile`. The form still has to cope with an empty name box, because `name` is present only when the account has a name.